**I'm sketching the architecture for a self-hosted sandbox in Claude Managed Agents. Which parts go on my side of the line and which on Anthropic's?**

Put only tool execution on your side. In an environment with `config.type: "self_hosted"`, bash, file operations and code run inside your container. The agent loop belongs on Anthropic's side, because it stays on Anthropic's orchestration layer.

Draw a link crossing the line for tool inputs and outputs. They pass through Anthropic's control plane, since the model has to see what a tool returned. When the agent runs `ls` in your container, the directory lives with you, but the command and its printed listing travel through Anthropic. Place `web_search` and `web_fetch` on Anthropic's side too, as its servers run those two tools in both environment types.